Vaisala Xweather, a plugin in the Claude marketplace, has several tools for current conditions. They include `xweather_get_current_weather`, `xweather_get_current_weather_impacts`, `xweather_get_current_active_weather_alerts` and `xweather_get_current_airquality`. Going by their names, these four address present weather, weather impacts, active weather alerts and air quality. They correspond to the real-time part of the plugin's real-time, forecast and historical coverage.